An online bookshop generates blurbs for its back catalog by submitting Claude requests through batch processing. A few come back refused. The plan is to gather them, pull a discount token out of each result, and resubmit them to another model in tomorrow's batch.

Neither half of the plan works. The discount token belongs to fallback credit, a beta feature that bills a retry on another model as if the conversation had been there from the start. Batch processing doesn't return these tokens, and it doesn't redeem them either. The shop has nothing to collect from its batch results, and a token obtained elsewhere earns nothing inside a batch.

Fallback credit applies to retries you write on the Messages API outside a batch. Send `fallback-credit-2026-07-01` on both requests, take `fallback_credit_token` from the refusal's `stop_details`, and retry on a permitted fallback model within 5 minutes.